An accountant is looking at an invoice table inside a Claude conversation and writes, "select the overdue ones." The table is an MCP App, the interactive UI that a developer's MCP server renders in Claude, and its developer, Tomoko, has given Claude no way to alter what is on screen. The accountant ticks forty rows by hand.

Tomoko can add app tools. App tools are tools that a developer registers in the MCP App's UI so that Claude can change what the app shows, such as a list on screen or the selected rows. With a tool for row selection registered, Claude has something to call for that request.

Two limits apply. App tools aren't available in every organization, so Tomoko checks access before building. They also need a connector backed by a remote server.